# What revocation and deletion accomplish under workload authorization grants

Three kinds of secret material meet in self-hosted Claude Managed Agents when workload authorization grants (beta) are in use: the access tokens that authorization servers issue to agents, the key with which the server signs grants, and older secrets that a `wag` vault credential has replaced. Each ends in its own way.

An access token outlives the decision to withdraw it. It can work until it expires even if it has been revoked, and the self-hosted servers keep using a session's token until it nears expiry, for no more than an hour. Deleting the `wag` credential offers no shortcut. When the credential or its vault is deleted or archived, running sessions go on calling the MCP server with another credential or none. Both therefore stay in place when an agent's access is being stopped.

A replaced secret is the case in which deletion is correct. After a `wag` credential takes over and nothing uses the earlier secret, that secret is revoked at its issuer and its credential is deleted. Archiving falls short here because it can leave a secret stored.

A leaked signing key calls for action right away. Every leak rule of the issuer setup applies, and the receivers in those rules include authorization servers. Each authorization server then revokes the agents' tokens, which remain subject to the same limit as any other revoked token: they can work until expiry.